Nobody watches the agent that prepares a film crew's call sheets at night. Running on claude-opus-5-6, it pulls the shooting schedule, looks up locations and assigns arrival times in a chain of function calls. One malformed argument early in the chain leaves the crew with no sheet in the morning.

Reliable agentic systems require guaranteed schema conformance, and this is why building agentic workflows is one of the named cases for strict tool use on Claude Platform. Without strict mode, the model might send incompatible types or omit required fields, which causes runtime errors.

The developer gives each tool a JSON schema in `input_schema` and sets `"strict": true` as a top-level property of its definition. At every step where the stop reason is `tool_use`, the inputs follow the schema and the tool name is valid.